The `.mcp.json` file of the Product Counsel Plugin in Anthropic's claude-for-legal repository configures five connectors: Slack, Google Drive, Linear, Atlassian (Jira issues and Confluence pages) and Asana. Connecting a tracker feeds three parts of the plugin. The cold-start interview pulls launch history, the launch-review skill pulls ticket context, and the launch-watcher agent monitors the calendar.